**Decision guide: upgrading self-hosted Claude Managed Agents and migrating GKE sandboxes**

Self-hosted Claude Managed Agents, available by request through an Anthropic account team, runs each session's tools in a sandbox pod that the Agent Sandbox add-on manages on Google Kubernetes Engine (GKE). GKE is replacing that add-on's `v1alpha1` API with `v1beta1`. An operator who also plans a release upgrade has to pick an order, and the cluster's GKE version decides it.

| GKE version | Order of work |
| --- | --- |
| Before 1.36.3-gke.1767000 | Complete the release upgrade. Begin the move only when you're sure you'll stay on the new release. |
| 1.36.3-gke.1767000 or later | Upgrade the server chart. Skip the upgrade guide's `helm upgrade` for the sandbox chart and take the migration path for your GKE version. |

**Can you still roll back?** On an older cluster, the move opens with an upgrade to 1.36.3-gke.1767000 or a later 1.36 version, where GKE serves both APIs. GKE can't go back to 1.35 afterward, and a rollback to self-hosted release 0.16.0 or earlier needs 1.35.

**Are you ready?** All of these must hold:

- The server already runs the latest release.
- You have that release's archive, and its images are pushed.
- Your Helm is version 3, or version 4.1.1 or later.
- You hold cluster administrator rights.
- Automated sync, such as Argo CD's, is off and stays off until its source matches your changes.

**When should it happen?** Sandboxes can stop working at the cluster upgrade and stay broken until the move ends. Practice on a staging cluster, then choose a time when few sessions are running.

A cluster that has already reached 1.37.2-gke.1325000 no longer fits this path: GKE removes `v1alpha1` there, and you recover the cluster rather than starting with the move.